A hotel near the coast is preparing for its summer season. Inês, the front desk manager, already has an automated voice assistant handling calls, but its greeting still mentions winter opening hours, she dislikes how it sounds, and she wants to change the language it speaks and the instructions it follows.

If the assistant is an ElevenAgents agent, she can make all four changes through the ElevenLabs plugin for Claude. The plugin connects Claude to her ElevenLabs workspace, and its marketplace listing says users can "Update prompts, voices, languages, and first messages." The prompt carries the agent's instructions, and the first message is its opening line, which is where her outdated greeting sits.

Once she has signed in with ElevenLabs, Inês makes these updates from the Claude chat itself, without leaving it.